A developer prototyping a chess-commentary bot wants the smallest possible definition to get started, with room to tune model settings later.

In Claude Managed Agents, an agent is a persisted, versioned configuration that must exist before any session can start, and `agents.create()` requires just two fields. `name` is a human-readable label of 1-256 characters. `model` identifies the Claude model. With the TypeScript SDK:

```ts
const agent = await client.beta.agents.create({
  name: "Chess Commentator",
  model: "claude-opus-5-6",
});
```

Here `model` is a bare ID string. It can instead be an object taking `id`, `speed`, `effort` and `inference_geo`, which is the form to use when those settings need to accompany the model ID. Everything else, including `system`, `tools`, `mcp_servers` and `skills`, is optional. Sessions then reference the returned `agent.id`.